A certificate authority (CA) with a key that could be exposed must never go back onto a Claude Enterprise MCP tunnel. Once it is revoked, any install still using it starts failing requests immediately. Normally there are two ways to end those failures: an Owner adds the CA again, or you replace it. For a CA whose key could be exposed, the first is forbidden, so replacement is how the installs recover.